**Why adding up connected systems overstates revenue**

One order can leave a record in a storefront, a payment processor and the books: placed in Shopify, settled through Stripe, entered in QuickBooks. Adding revenue from every connected source counts that order more than once and can inflate the total, sometimes by double. In one illustration, summing all three systems shows USD 129,000 when actual revenue was USD 43,000. Choosing a single system for revenue and naming it in the report avoids the error. Anthropic's Small Business plugin lists this as "the same sale counted twice" in its report-builder gotchas file.